**I've noticed some patterns in my Microsoft Clarity data and want to test a design change properly. Am I right that Automations.app's Microsoft Clarity Skills plugin for Claude can help set up the experiment?**

You are. The plugin includes a skill named clarity-experiment-design, which designs a controlled UX (user experience) experiment starting from Clarity aggregate observations. Its Claude marketplace listing says the design comes with explicit outcomes, sample assumptions and guardrails. The patterns you noticed in aggregate Clarity data serve as the starting material, and the skill's product is an experiment design that includes those three elements.